Before sharing a screenshot, photo or drawing with Claude, check the format it was saved in. Claude takes image uploads in WebP, GIF, PNG and JPEG. For example, a screenshot stored as a PNG file or a photo stored as a JPEG file fits the supported set and can be attached as it is.